**Our PAC script names a real proxy for the inference host, so the agent always uses it, right? Yesterday a local Code session in Claude Desktop on 3P went direct anyway.**

Not always. Check whether your PAC (proxy auto-configuration) rule or OS answer for the inference endpoint also allows `DIRECT` alongside that proxy. If it does, and the proxy accepted no connection at the moment the local Code session started, the agent (the Claude Code engine that runs the session) connects directly, while the Claude Desktop window can still be proxied. In `main.log`, a line containing `handing out no proxy` marks a local Code session that got none. To change this, adjust the PAC rule for the inference host or pin `egressProxyUrl`.